**I don't want the CA private key inside the cluster that runs our MCP tunnel. If I bring my own CA, is that solved?**

Not with the option called **Your own CA**, because its key is still in the deployment. Of the three certificate options for a Claude Enterprise MCP tunnel, only **Your own server certificate** keeps the key of the certificate authority (CA) out. The setup token option leaves the key in the deployment as well.

The cost is extra work on your side. You create a dedicated CA, you issue the server certificate for the stack's proxy (`mcp-proxy`), and you renew it. **Your own server certificate** is also the required option when you deploy with `kubectl apply` or Kustomize.